**We're a small organization and not on Claude Enterprise. I assumed any org with an API key could manage RBAC group membership. Can I call the endpoint that removes a member?**

No, an API key alone isn't enough. Anthropic makes the RBAC Groups API, which manages role-based access control groups, available to Claude Enterprise organizations only. That restriction covers the beta Remove RBAC Group Member endpoint, `DELETE /v1/organizations/rbac_groups/{rbac_group_id}/members/{user_id}`. If your organization isn't on Claude Enterprise, this part of the Claude API isn't open to you. Even on Enterprise, groups provisioned by an identity provider (source type `"scim"`) can't have their membership edited through the API.